Claude Academy's AI Fluency for Educators course follows Lesson 4 with a short quiz through which learners can earn a completion badge. It also points to two related courses. AI Fluency: Framework & Foundations gives extended practice with the 4Ds (Delegation, Description, Discernment, Diligence) across all contexts, and completing it earns a completion badge as well. Teaching AI Fluency is for educators who want to bring AI Fluency to their students.